**When Claude's answer comes through Telegram in several pieces, only the first piece shows as a reply to my message. I assume that's the default and I can change it?**

Correct on both counts. In the Telegram plugin for Claude Code, `replyToMode` controls threading when a long response is split into chunks. It takes three values:

- `first`, the default, threads only the first chunk under the inbound message, which is what you are seeing.
- `all` threads every chunk under the inbound message.
- `off` sends all chunks as standalone messages.

Change it with the `/telegram:access set <key> <value>` command, for example:

```
/telegram:access set replyToMode all
```